**Can one Claude call tell my system whether to filter a comment automatically or send it to a person?**

It can give you a risk level to route on. Anthropic's Python `assess_risk_level` example builds a prompt from the message, your unsafe categories and instructions for evaluating risk on a scale of 0 (no risk) to 3 (high risk). The prompt asks Claude, here `claude-haiku-4-5-20251001`, for JSON with the risk level, the violated categories and an optional explanation:

```python
assessment = json.loads(text_block.text)  # text_block: first text block of Claude's response
risk_level = assessment["risk_level"]
violated_categories = assessment["categories"]
explanation = assessment.get("explanation")
```

Your larger system then uses `risk_level` to automate content filtering or to flag the comment for human review.